During code review at a property-management startup, Oluwaseun notices a validation rule in a pull request. It takes the identifiers of files uploaded to the Claude API and rejects any that don't match a fixed pattern and an exact number of characters, copied from the samples the author had seen.

He asks for the rule to be removed. In the Claude API's file metadata, such as the FileMetadata objects that List Files (`GET /v1/files`) returns, the `id` field is a string that serves as a unique object identifier. A value looks like `file_011CNha8iCJcU1wXNR6q4V8w`, but the format and length of these IDs may change over time. A check built on today's shape could reject a valid ID later.

The team stores each `id` as a variable-length string, compares it whole, and passes it back unchanged, for example in the `ids[]` filter of List Files.